**Q: Our organization keeps a plugin library on claude.ai. I thought Claude Code marketplaces always needed a repo, path, or URL, so what do I point it at?**

You don't need a source for this kind. In terminal sessions where plugins sync from your claude.ai account, claude.ai can list plugin marketplaces for you, including your organization's plugin library and plugins you uploaded to claude.ai yourself. You add one of these by its name.

Claude Code v2.1.273 or later is required. The marketplaces show up on the **Marketplaces** tab of `/plugin` in a session, and in the `From claude.ai:` section that `claude plugin marketplace list` prints in your shell.